Ingrid has just joined the maintainers of a Model Context Protocol (MCP) SDK. Her first ticket reads "build the sample server for testing," with no list of what it should expose.

The request traces to SEP-1730, the MCP SDK tiering proposal created on 2025-10-29, which asked SDK maintainers to implement an everything server based on a spec, for a Conformance Test Client to run against. The spec was sketched with four tools:

- `say_hello` returns simple text.
- `show_image` returns an image.
- `tool_with_logging` returns structured output and logs three events: start, process, end.
- `tool_with_notifications` returns structured output and has two notifications.

The sketch left the structured output formats and the notification details as placeholders, so Ingrid cannot take them from it. The proposal expected that a well defined server spec plus SDK documentation would make implementation easy with any coding agent. SEP-1730 is Final and historical.